A comparison between a baseline and a variant named v1, in which the `returns` subagent has been folded on a fresh git branch, is where the single-agent-loop-kit support-desk exercise heads. Both use the same reps. Getting there takes an audit (step 0), then step 1, which reuses the eval already present and, once the user accepts the token estimate, runs `python3 evals/run_eval.py --variant baseline --reps 2`; the fold is step 3. `ANSWER-KEY.md`, `single_loop/` and `example-run/` stay closed until the user permits. All of this is written in the runbook prompt that points Claude Code at the single-agent-loop skill in `../../skill`.